Keeping placeholder graphics from shipping depends on noticing that a template needs more photos than the brief provides. A manifest with one row per design hides that shortfall, while one that lists every image slot exposes it. Claude is instructed to name the gap, offer to reuse one photo in all slots, take more photos from the owner, or switch to a single-image template, and generate nothing until the owner picks. This rule belongs to canva-creator, a skill in Anthropic's small-business plugin.